**Troubleshooting: HTTP 403 from Delete Spend Limit (Claude API, beta)**

**Symptom.** A request to `DELETE /v1/organizations/spend_limits/{spend_limit_id}`, the Claude API's beta organization endpoint for deleting one spend limit, comes back with HTTP status 403 instead of 200.

**Why the status is not enough.** Two error codes specific to this endpoint share status 403, so the number alone does not tell them apart. The distinguishing value is in the response body, nested at `error.details.error_code`. With the body saved to `response.json`, this command prints it:

```bash
jq -r '.error.details.error_code' response.json
```

**If the value is `spend_limits_admin_api_writes_not_enabled`.** The organization cannot retrieve, set or delete spend limits with an Admin API credential. The name mentions writes, but the restriction is wider than that: it covers retrieving limits as well as setting and deleting them. The condition describes the organization and the kind of credential, not the particular spend limit ID in the path.

**If the value is `sandbox_egress_restricted`.** This is the endpoint's other specific code, and it also arrives with status 403. It is a different code from the Admin API credential restriction, so logs and error handlers should record it under its own name.

**If the value is neither.** Delete Spend Limit, like any method of the Claude API, can also return the API's general HTTP errors. Error handling that matches only the two codes above is incomplete, and it needs a fallback branch that keeps the HTTP status and the response body for inspection.